**Q: New here. In a really long chat in the Claude tab, at what point does Claude start summarizing the conversation? We use Sonnet 5.5.**

For Claude Sonnet 5.5 on a third-party deployment of Claude Desktop, the point is about 467,000 tokens. Version 19.39161.1, released December 17, 2026, moved summarization of long conversations in the Claude tab to that threshold, and the change was made for two models: Claude Sonnet 5.5 and Claude Haiku 5.5. Summarizing at that point costs less.

Treat the number as approximate, and apply it only to those two models in the Claude tab, since those are the ones the change covered.